# Troubleshooting: a region is not applying my customer-managed key

**Applies to:** the `cmek` (customer-managed encryption key) control in Google-managed data controls, a beta feature of the Claude API for Claude on Google Cloud's Agent Platform. Read the profile's settings with `GET /v1/user_profiles/{user_profile_id}/providers/google/data_controls`, then look up the region code in `cmek.status` when the control is enabled.

A region's status has one of five types: `not_configured`, `pending`, `active`, `failed` or `suspended`. An `active` status means that the configured key passed validation and the region applies it. The other four explain why it does not.

**The status is `not_configured`.** No key has been set for this region.

**The status is `pending`.** Either the region is still validating the key, or the key has passed validation and the region has not started to apply it. Read the `error` field next. It gives the reason that the latest validation attempt failed, and it is `null` when no attempt has failed.

**The status is `failed`.** The region gave up retrying validation before the key passed. Here `error` is always a string, and it says why the region cannot use the configured key. Validation restarts when you send the region a key again. A new key is not required, because the same key can be sent a second time.

**The status is `suspended`.** This state concerns approval. Anthropic has withdrawn or paused its approval of customer-managed keys for this profile, and the region therefore does not apply the control.